**What's in a federation issuer object?**

*What fields should I expect on each issuer returned by the Claude API's `GET /v1/organizations/federation_issuers`, and how would I recognize an issuer ID in my logs?*

In the example response for this beta endpoint, List Federation Issuers, the issuer's `id` starts with `fdis_` and its `type` is `"federation_issuer"`. Here is an excerpt:

```json
{
  "id": "fdis_01SDCCSbTxrXDpWc1phhtcfK",
  "type": "federation_issuer",
  "name": "github-actions",
  "issuer_url": "https://token.actions.githubusercontent.com",
  "check_jti": true,
  "max_jwt_lifetime_seconds": 0,
  "jwks_polling_disabled_at": "2019-12-27T18:11:19.117Z"
}
```

Besides `name`, `issuer_url`, `check_jti`, `max_jwt_lifetime_seconds` and `jwks_polling_disabled_at`, the example issuer has two nested objects, `jwks` and `poll_status`. The values above are sample values. To see your own issuers, call the endpoint with an OAuth access token that has the `org:admin` scope; Admin API keys are not accepted.